When no seed doc has been supplied as a template for a type of demand letter, a fallback structure is still needed. Five skeletons fill that gap in Anthropic's claude-for-legal repository, one each for payment demands, breach/cure notices, cease-and-desist letters, employment separation demands and preservation demands. They list headings and expected content, and the instruction attached to them is "Deviate when the facts require." These are the soft templates of the `/demand-draft` skill in the litigation-legal plugin, and they apply only in the absence of a seed doc.